`pending_configuration` is the Admin API `status.type` of a customer-owned Amazon S3 bucket in Enterprise Frontier Safeguards (beta) that is registered but not yet activated; the Claude Console calls it **Needs setup**. The value `available` means the bucket is activated and no workspace uses it, which the Console shows as **Ready**. The value `active` means at least one workspace is set to use the bucket, shown as **Active**. An `available` or `active` bucket whose `healthy` field is `false` appears as **Failed last check**.